**Anthropic.GoogleCloud 0.2.0: native OpenTelemetry tracing**

Anthropic.GoogleCloud 0.2.0 is the release of the Anthropic C# SDK's Google Cloud package that added native support for OpenTelemetry tracing to the client. It was published on 2026-10-14. OpenTelemetry is an open standard for telemetry, and its traces are made of spans, which are records of individual operations. With this release the SDK produced its own spans, which an application obtained by adding the `com.anthropic.sdk.csharp*` source to its tracer provider. The release also provided ways to disable the tracing.